Getting a string out of a Claude API response in Ruby involves a type check first. The Anthropic Ruby SDK returns output as blocks under `message.content`, so code keeps those whose `type` is `:text` and reads `text` from each. This version names the model with a constant, and the symbol `:"claude-opus-5-6"` would work there too:

```ruby
message = Anthropic::Client.new.messages.create(
  max_tokens: 1024,
  messages: [{role: "user", content: "Hello, Claude"}],
  model: Anthropic::Model::CLAUDE_OPUS_5_6
)

message.content.each { |block| puts block.text if block.type == :text }
```